Logs and stack traces should be cut down to the relevant 20 or 30 lines before they are pasted into Claude Code. Large material, such as lockfiles, build logs and data dumps, should not be pasted at all. It belongs on disk, with the prompt referring to it by path so that Claude can read selectively. The reason for both practices is that pasted text sits in context, in full, for the remainder of the session.